**When Claude shows me photos in a chat, where do they come from, and can I get to the original page?**

They come from web search results powered by Bing. With web search enabled, Claude selects images from those results and displays them next to its text response. Every image includes a source link, which takes you to the original page for more details.

Because Bing powers Claude's image search, the relevant privacy document is the Microsoft Privacy Statement, available at https://www.microsoft.com/en-us/privacy/privacystatement. Image results are part of web search and don't have a setting of their own.